After finishing a research interview in May 2026, a freelance illustrator on Claude Pro starts a note listing what she handed over. She writes down only "my answers" and wonders whether anything else belongs on the list.

Her interview was an Anthropic Interviewer session. Anthropic Interviewer is a research survey tool on Claude Free, Pro and Max, and for sessions completed on or after March 23, 2026, Anthropic collects four kinds of information:

- the responses given during the interview
- any associated survey or study metadata
- associated account data
- metadata about participation, such as timestamps and session identifiers

Anthropic refers to all of this together as "Study Participation Data". Her note should include the other three items alongside her answers, since the term covers more than the words she contributed.